**Q: Are the session and token numbers in Claude Desktop usage analytics exact? One user's app crashed mid-task and the count looks low.**

They are approximate. The **Desktop usage** page, which administrators of Claude Desktop third-party (Desktop 3P) deployments open from **Organization settings > Desktop 3P > Desktop usage**, shows counts that each app reports to Anthropic every few minutes during use and when it quits. An app that stops unexpectedly can lose its last few minutes of counts, which could explain the low number for your user. Read the page's sessions and tokens as close estimates of use rather than as an exact ledger.